Consider a job on Claude Opus 4.5 that consumes 10 million input tokens and generates 2 million output tokens. At base prices of $5 and $25 per million tokens, the bill is $50 for input plus $50 for output, $100 in total. Half of each amount comes off when the work is submitted through the Batch API, bringing the total to $50, because the 50% batch discount on this model applies to input and output alike.